**Exceeding the hook output cap in Claude Code**

The 10,000-character cap on Claude Code hook output applies to `additionalContext`, `systemMessage`, `initialUserMessage`, and plain stdout. When one of these goes over, Claude Code saves the output to a file in the session directory and replaces it with the file path plus a preview of up to the first 2,000 characters. `PreCompact` stdout is the exception to this handling. Claude Code doesn't ask Claude to read the saved file, so keep anything Claude must always see within the cap.